List Plugin Shares, `GET /v1/organizations/plugins/{plugin_id}/shares` in the Claude API's Plugins API, applies to member-owned Plugins. When `plugin_id` identifies an organization-owned Plugin, the endpoint responds with 404. The reason is that an organization-owned Plugin has installation settings instead of shares, so this path has nothing to list for it. The Plugins API is open to Claude Enterprise organizations only.